**Q: My Claude Code session has a huge early history, but I don't want to lose the last few exchanges. Can I shrink only the old part?**

A: Yes. Claude Code 2.1.141 added "Summarize up to here" to the Rewind menu, which compresses earlier context while keeping recent turns intact.

Two other additions in that release help when you work across many sessions. `/feedback` can include recent sessions, from the last 24 hours or the last 7 days, for issues that span more than the current session. The session list in `claude agents` can also be scoped to one directory:

```bash
claude agents --cwd <path>
```